A writing-assistant company lets customers choose among several Claude models. One model reasons without being asked, another never does, and the developer has started writing a branch for each.

In the Messages API, adaptive thinking, where Claude decides per request whether and how long to think, is on by default. For models where it is off by default, setting `thinking` to adaptive turns it on. Sending that value works on both kinds of model, as in this Python SDK call:

```python
client = anthropic.Anthropic()

response = client.messages.create(
    model="claude-opus-5-6",
    max_tokens=16000,
    thinking={"type": "adaptive"},
    messages=[{"role": "user", "content": "Tighten the argument in my essay outline."}],
)
```

Going the other way is less uniform. `thinking: {"type": "disabled"}` turns thinking off only on models that accept that value, so an "off" switch can't be assumed for every model offered.